**Every Google Cloud surface shares one issuer in our Anthropic setup. So where do I actually control who gets Claude API access? I was going to leave the rule loose for now.**

Control it in the federation rule's `match` block, and tighten it from the start. In Workload Identity Federation, the single issuer `https://accounts.google.com` covers Cloud Run, Cloud Functions, App Engine, Compute Engine and GKE with Workload Identity, so rules are what tell workloads apart. Lock `match` to the narrowest scope that fits your use case:

```json
"match": {
  "audience": "https://api.anthropic.com",
  "claims": {
    "sub": "104892101234567890123",
    "email": "inference-worker@my-project.iam.gserviceaccount.com"
  }
}
```

Avoid `subject_prefix` for Google tokens: with a trailing `*` it matches arbitrary service accounts in every Google Cloud project.